**Q: Since the upload response is already `input_required`, I figured I could ask the user to pick a folder in the same response. Does that work with Claude?**

No. In the experimental MCP file extension (`io.modelcontextprotocol/files`), the upload request is the `input_required` result that your server returns to Claude's first `tools/call`, with `requestState` and the upload targets. It has to leave `inputRequests` out, because Claude refuses an upload request that also asks for other input. A tool that moves a file shouldn't return an input request at all. A valid upload request looks like this:

```json
{
  "result": {
    "resultType": "input_required",
    "requestState": "...",
    "_meta": {
      "io.modelcontextprotocol/files": {
        "uploads": [
          {
            "fileId": "file-1",
            "url": "https://upload.example.com/u/01JD3V7K2M?sig=...",
            "headers": { "Content-Type": "application/pdf" },
            "credentials": "omit"
          }
        ]
      }
    }
  }
}
```